A bakery chain's lease on its first server ends this month. A second server, added later, also carries Claude's calls to the recipe costing tool, and it has always received its certificate as a copy from the first.

In a Claude Enterprise MCP tunnel on Docker Compose, the newer machine is an added host: it uses the first host's server certificate and certificate authority (CA). When setup issued the certificate, only the first host renews it. To make the added host the first host:

1. Copy everything in `data/` except `connect-token` from the first host, with the same owner and mode.
2. Delete any transfer copy, but keep your backup of `data/`.
3. Move the daily renewal to that host.
4. Create both containers again there.

This is needed only when a first host is removed while added hosts that use its certificate stay. Otherwise, skip it.